**Error verification with the MCP Inspector**

Error verification is part of the "Test the edges" step in the MCP Inspector's development workflow for a Model Context Protocol (MCP) server. The guidance is to check that the errors a server returns are as intentional as its successful responses. After sending an invalid input or omitting a required prompt argument through the Inspector, read the error that comes back and confirm it is the one the server was meant to produce.